**Q: My MCP app passes every test in MCP Inspector, so payload size can't be why it breaks in Claude Desktop, right?**

That conclusion doesn't hold, because the two environments treat size differently. The payload-budgeting reference of the `build-mcp-app` skill (mcp-server-dev plugin) says that when an app works in MCP Inspector and breaks in Desktop, the likely cause is that Inspector has no cap on tool results while Desktop does. Claude Desktop truncates tool-result text at roughly 150,000 characters, and a result over the cap is replaced with a file-pointer string. A large result can therefore reach your widget intact in Inspector and fail to parse in Desktop.